The size of a wrong result tells you where to look. If all usage came back, check for an empty entry attached to a tag key that your organization never created. If nothing came back, compare the value's case with the real one (`alpha` won't match `Alpha`), then confirm that the key exists, because a value on an uncreated key matches nothing. Both checks concern the project tag filter of the Usage and Cost Analytics API, a Claude Platform beta that uses the header `analytics-usage-cost-2026-08-24`.